The team behind a language-tutoring app wants review records in its AWS bucket to disappear after ten years, and an engineer is hunting through the setup file for something to edit.

The bucket belongs to customer-owned storage, part of Enterprise Frontier Safeguards (EFS, in beta) on Claude Platform, which places data in a bucket in your own cloud account. In the Amazon S3 setup file, exactly one value is yours to set: `ReviewExpiryDays` in the CloudFormation template, or `review_expiry_days` in the Terraform file. It counts the days after which Safety Case files and your team's responses expire. The default is 2,555 days, about 7 years, and the maximum is 9,999. For roughly ten years, the engineer sets 3,650. A changed number also applies to files that are already in the bucket.